**Discovering and then retrieving a prompt in MCP**

Before an AI application can show a menu of templates from a Model Context Protocol (MCP) server, it has to learn which prompts exist and what arguments each takes. An array of prompt definitions supplies that information, and the method that returns it is `prompts/list`. Once the user has picked a prompt, the client needs its actual content, which arrives as an array of prompt messages. The call for that step is `prompts/get`.